While building a weather dashboard, Amara watches Claude try to download data from a website she has never approved. The command fails immediately, and she wonders how to grant access.

She is running Claude Code with its sandbox, which restricts the sites that commands may reach. Claude Code 2.1.349 changed the sandbox's network prompt. A command to a site you haven't allowed now fails at once, and a card asks about the site after the turn ends. The card offers two shortcuts. `Ctrl+X O` allows the site for this session, and `Ctrl+X Y` allows it always. Claude then retries. Amara expects to use this data provider in every future session, so she presses `Ctrl+X Y`. For a site she needs only today, `Ctrl+X O` would be the fitting choice.